A company ordering merch for its staff, a club or event organiser, and someone making a gift may all want branded merch without turning to a design tool or a print vendor. Those three are the examples given of the intended audience, covering both individuals and teams, for the Merch Maker plugin on the Claude marketplace, whose tagline is "Turn an idea into merch."